**Q: Our infra team limited a self-hosted runner pool to a few members. I have its `ccpool_` ID, so I just set `environment_id`, right?**

Having the ID isn't enough. A self-hosted runner pool that only some members may use is a restricted pool, and the Claude Tag API (beta, available to Claude Enterprise organizations only) won't put a Slack channel or workspace on one. The request returns `400` with `runner_pool_restricted`. If it also set the channel up, the `error_code` is `slack_channel_set_up_settings_refused` instead.

Ask an organization owner to make the move in claude.ai, where the Claude Tag settings sit under **Organization settings > Claude Tag**. The owner is also the person who moves a channel or workspace off a restricted pool later.